**Three routes to a helper agent**

A consultant named Tobias is sketching an internal tool on the Claude Agent SDK and wants the main agent to hand off side jobs to helpers. Before writing anything, he asks where those helpers are supposed to live: in code, in files, or somewhere else.

The helpers are called subagents, separate agent instances that the main agent spawns for focused subtasks. The Claude Agent SDK offers three ways to get them:

- **Programmatically:** pass the `agents` parameter in the `query()` options.
- **Filesystem-based:** write each agent as a markdown file in a `.claude/agents/` directory.
- **Built-in:** rely on the `general-purpose` subagent, which Claude can invoke at any time via the Agent tool with nothing defined.

For an SDK application like the one Tobias is building, the programmatic route is the recommended one, so he starts with `agents` in his options.